Two backend developers at a travel startup are arguing over a whiteboard. They want their Claude app to discover and run tools from a separate program, and each has invented a different set of message names for it.

MCP already defines those messages. An MCP server provides tools, and an MCP client is the bridge that connects the app's server to it. Once connected, the two exchange message types defined in the MCP specification. The main ones come in two pairs:

- ListToolsRequest and ListToolsResult: the client asks which tools the MCP server provides and receives the complete list.
- CallToolRequest and CallToolResult: the client tells the MCP server to run a specific tool with given arguments and receives the execution results.

The first pair covers discovery and the second covers execution, which are the two needs on their whiteboard.